The manual agentic loop, where your code handles every Claude API request and tool execution, suits cases in which you want to own the entire loop. One is needing control that the SDK tool runner does not expose: a custom transport, request shapes the SDK cannot build, or per-token streaming on SDKs whose runner does not support it. Another is preferring not to take the runner's beta dependency. A third is control flow that doesn't fit the runner's per-turn hooks, such as interleaving unrelated work mid-loop.